Sending a contact invitation in Zoom team chat uses the API Send new contact invitation, which is the only API under each of two classic OAuth scopes, `chat_contact:write` and `chat_contact:write:admin`. Looking contacts up is handled separately, through List user's contacts and Get user's contact details. The Zoom plugin in Anthropic's knowledge-work-plugins repository places that pair under the scope "View current user's team chat contact information", named `chat_contact:read`.